**Two placements for the classifier-refusal note**

The classifier-refusal note tells Claude Opus 5.6 that a safety classifier stopped its response:

```text
Your response above was stopped by a safety classifier — this is not a tool or API error. The rest of it was withheld, and tool calls in it that had not finished did not run. Do not produce that content again, even reworded. Assume the stop was right. Tell the person that an automated safety check stopped the response and don't guess why it happened.
```

Its position depends on what the application kept. With the stopped response still in the history, send it in a new `user` message that begins with an error `tool_result` block for each tool call that didn't run. With none of that response kept, append it as a `text` block to the end of the last `user` message.